`egress.mode` in `cma-values.yaml` sets what the sandbox pods of self-hosted Claude Managed Agents on Kubernetes can reach. It has three values. `closed`, the default, allows your servers and the dispatcher (the component that gives each session its pod) and no DNS server. `publicInternet` allows your servers, the dispatcher, a DNS server, and the public internet. `gateway` allows your servers, the dispatcher, and the hosts that you list, reached through the egress gateway.